# How to install Claude Desktop on Linux from a `.deb` file

The Claude desktop app for Linux is in beta and supports Ubuntu 22.04 or later and Debian 12 or later. The usual route is Anthropic's apt repository. When you can't install that way, fetch the `.deb` package file from the repository directly.

**1. Download the package.** This command finds the newest package for your architecture in the repository index and saves it in the current directory:

```bash
curl -fLO "https://downloads.claude.ai/claude-desktop/apt/stable/$(curl -s "https://downloads.claude.ai/claude-desktop/apt/stable/dists/stable/main/binary-$(dpkg --print-architecture)/Packages" | grep '^Filename: pool/main/c/claude-desktop/claude-desktop_' | sort -V | tail -n 1 | cut -d' ' -f2)"
```

A failure that reads `Remote file name has no length` means the lookup produced no package path. The index may have been unreachable, for example on a network that blocks `downloads.claude.ai`, or there may be no package for your architecture. Check that you can reach that host and that `dpkg --print-architecture` prints `amd64` or `arm64`, since nothing else is published.

**2. Install it.** Open the file in a software installer such as GNOME Software, or run apt from the directory that holds the download:

```bash
sudo apt install ./claude-desktop_*.deb
```

Should apt answer `E: Unsupported file ./claude-desktop_*.deb given on commandline`, no `.deb` in the current directory matched the pattern. Make sure the download finished, change to the directory with the file, and repeat the command.

**3. Know what the package set up.** It places Anthropic's signing key at `/usr/share/keyrings/claude-desktop-archive-keyring.asc`. It also registers the apt repository, unless you turned registration off with `CLAUDE_DESKTOP_ADD_REPO`, so later versions come with your system's regular package updates.